Midway through a session, a novel-editing assistant changes which `anthropic-beta` headers it sends. Model, system prompt and tools stay the same, the replies arrive normally, and the cache report names no specific cause.

Cache diagnostics on the Claude API returns the `cache_miss_reason` type `unavailable` when diagnostic information was not available, although the request was processed normally. That includes the case where `model`, `system` and `tools` match but another prompt-affecting parameter differs: `tool_choice`, `thinking`, `context_management`, `output_config`, `output_format`, or the set of active `anthropic-beta` headers. It also covers very long conversations where the divergence lies beyond the comparison horizon, worth remembering for lengthy manuscript sessions. The developer should keep those parameters constant for the lifetime of a cached conversation. If `unavailable` persists, the next step is the manual troubleshooting checks for prompt caching.